Developers at Kenji's game studio keep connecting their coding assistant to outside tool servers, and he tracks them in a hand-edited spreadsheet that is always out of date. These are MCP servers, and in Claude Code they count as an egress path, meaning a route by which session content can leave a machine. Kenji has four managed controls for them: the managed settings keys `allowedMcpServers`, `allowManagedMcpServersOnly` and `deniedMcpServers`, and the `managed-mcp.json` file.

For a record of what is in use, he can collect Claude Code's OpenTelemetry events. `mcp_server_connection` logs server connects, disconnects and connection failures, while `tool_decision` and `tool_result` record the MCP tool calls. Without `OTEL_LOG_TOOL_DETAILS=1`, the connection event omits `server_name`. That variable can add sensitive session content, so it needs a collector approved to hold it.